Grounding the responses of large language models (LLMs) in governed, accurate enterprise data context is the stated benefit of one MCP server offered as a plugin in the Claude marketplace. The server lets AI agents discover and explore data assets in Cloud Data Governance and Catalog (CDGC). This grounding claim comes from the listing for the plugin, which is named Informatica Catalog Discovery.